Before estimating a project, a consultant named Ravi wants to know how large Zoom's appointment-booking API is, so he can tell a law firm how much integration work to expect.

The Scheduler reference in the Zoom plugin, a partner-built Claude plugin in anthropics/knowledge-work-plugins, counts 21 endpoint operations across 13 path templates and 9 tags for the Zoom Scheduler API. A tag is the group heading under which operations are filed. Three tags hold five operations each: availability, scheduled events and schedules. The other six hold one operation apiece: analytics, Routing Forms, scheduling links, shares, team and users. There are fewer path templates than operations because one path can accept several methods; `/scheduler/schedules/{scheduleId}`, for example, takes GET, PATCH and DELETE. Ravi can tell the firm that 15 of the 21 operations sit in those three larger groups.